**Q: My understanding is that `srt-win profile status` rechecks the problem exclusions rather than repeating what the grant saw. Correct?**

Yes. In Anthropic Sandbox Runtime (srt) on Windows, `srt-win profile status` looks again at each exclusion whose deny could not be written, so its report reflects the access lists as they read now. An exclusion that has been opened up since the grant ran is reported as `unprotected` at the next session start. One that can be denied by now gets its deny on the next run of the grant. None of these objects makes the grant incomplete: a profile grant reads as incomplete only when a run was cut short.